**Fewer retrieval calls after moving from Claude Fable 5**

A team upgrades its research assistant from Claude Fable 5 and notices that some questions now get answered from memory, with the retrieval tool untouched. If the assistant runs at `low` effort, this matches a known difference: at that level Claude Fable 5.1 is less inclined to search than its predecessor. Lifting effort for the whole conversation isn't always necessary. Sometimes the simplest remedy is a higher level only for the affected turns, which is called changing effort mid-conversation.